The allowlist of the Telegram plugin for Claude Code stores numeric Telegram user IDs such as `412587349`, not usernames. Numeric IDs are permanent, while usernames are optional and mutable. Two commands manage entries directly: `/telegram:access allow <id>` adds a user ID and `/telegram:access remove <id>` takes one off the list.

```
/telegram:access allow 412587349
/telegram:access remove 412587349
```